An IT administrator at a large company gets a request from the legal department to switch on the new legal tools for Claude, along with two questions: which model is behind them, and are they open source? The updates in Anthropic's "Claude for the legal industry" release built on Claude Opus 4.7, which Anthropic called at the time its most capable publicly available model for legal reasoning and long-document work. The new MCP connectors, which link Claude to legal software, and the practice-area plugins, which package tasks for specific legal roles, are open source and available in Claude Cowork. To turn them on, enterprise admins enable them in workspace settings.